**Q: The allow and block lists for the built-in browser work with the Admin Console. Is the same true for cookie import, sign-in codes and client certificates in Claude Desktop on 3P?**

Those three are different. In Claude Desktop on 3P (third-party deployments), they are Capabilities keys without the Admin Console badge, the mark for keys that also work with that kind of deployment. Cookie import is `builtinBrowserDataImportEnabled` ("Import cookies from other browsers"). Sign-in codes are `builtinBrowserSignInCodesEnabled` ("One-time sign-in codes"). `builtinBrowserClientCertificateHosts` names the sites allowed a client certificate in the built-in browser and preview panes. Set them through an MDM profile, the local configuration file or a bootstrap server, unless a label on the key's entry says otherwise.